The `agent` field in a Claude Managed Agents session creation request accepted a new type on June 30, 2026:

```
type: "agent_with_overrides"
```

Passing `agent` with this type let the request replace the model, system prompt, tools, MCP servers or skills. The replacement applied to that single session. The agent itself was left unchanged by the override.